Why would a Claude API request whose markers all use a 1-hour TTL still write to the 5-minute cache? Check whether a server tool ran, such as web search, web fetch or code execution. In a request with at least one `cache_control` marker, the API automatically caches the server tool's result before the agentic loop continues, and that breakpoint keeps the default 5-minute TTL regardless of your settings. To see these writes, look in the response's `usage` under `cache_creation.ephemeral_5m_input_tokens`.